`needs_revision` is the verdict with which the grader agent in Outcomes, a Claude Managed Agents beta feature, sends work back to the writer agent for unmet rubric criteria. The Claude Cookbook's EV fast-charging example (default model `claude-sonnet-5-5`) received it twice, although all six citations were live, matched their quotes and supported their claims. The first draft lacked a quantified demand-charge figure and cited a news article where an SEC filing was required. The second cited an 8-K press-release exhibit instead of a 10-K or 10-Q. Another run will likely differ.